**Why a plugin author may have no idea whether a plugin is used**

An author whose users are neither teammates they can ask nor members of an organization they administer receives no usage signal from Claude Code. The record of use lives on each installer's own machine, and Claude Code passes none of it to whoever wrote the plugin. Plugins listed in Anthropic's directory are a separate case, covered on claude.com under Track published plugin usage.